Not everyone wants to handle by hand each click and screenshot call that Claude makes during desktop control. Two starting points are recommended for developers who prefer to avoid doing so with `computer_toolset_20260801`, the computer use toolset. One is a partner's integration. The other ships in Claude's TypeScript and Python SDKs and carries beta status: the computer toolset class.